An IT administrator at an outdoor gear brand is asked to let both warehouse staff and accountants use Claude with company records. The two groups have different rights in the company's ERP, Fulfil, and he wants to know whether going through Claude would give anyone more reach than they have today.

The Fulfil connector scopes access to the person asking. Each request runs as the signed-in user over OAuth, a sign-in standard for authorizing one application to act in another. That user's permissions, model access (which record types they can reach) and record rules all apply. According to the listing, "Claude can't see or change anything that user couldn't already see or change in Fulfil." A warehouse picker asking through Claude therefore works within the picker's rights, and an accountant works within the accountant's.